Back from two weeks of leave, a warehouse operations lead named Daniel faces hundreds of unread messages in #shipping-updates. He could scroll through all of them or post "what did I miss?" to the whole group, and he likes neither option.

With Claude Tag he can catch up from a direct message (DM) with Claude. From a DM, Claude can search any public channel in the workspace when you name it, so you learn what happened without posting there.

Daniel opens his DM and writes, "Search #shipping-updates and tell me what changed in the last two weeks." Claude searches the channel for him, and nothing from the DM reaches the team's channels. The search covers public channels. Systems connected to a team channel, such as a tracker, stay with that channel and are not available in the DM.